**Decision guide: answer or escalate under `/customer-research`**

Anthropic's customer-support plugin includes a skill called `/customer-research`, which gives Claude criteria for choosing between answering a researched question itself and escalating or verifying it first.

**Signs that a direct answer is appropriate**
- Official documentation clearly addresses the question.
- Multiple reliable sources corroborate the answer.
- The question is factual and non-sensitive.
- No commitments, timelines or pricing are involved.
- Similar questions were answered before with confirmed accuracy.

**Subjects that call for escalation or verification**
- The answer involves product roadmap commitments or timelines.
- The question concerns pricing, legal terms or contract specifics.
- The question concerns security, compliance or data handling.
- The question involves a specific customer's custom configuration.

**Circumstances that call for escalation or verification**
- The answer could set a precedent or create expectations.
- The research turned up contradictory information.
- The answer requires specialized expertise that is lacking.
- The customer is at risk and a wrong answer could make the situation worse.

**Where the question goes**

| Kind of question | Destination |
|---|---|
| Technical or domain-specific | Subject matter expert |
| Roadmap, feature or capability | Product team |
| Terms, privacy, security or regulatory | Legal/compliance |
| Pricing, invoice or payment | Billing/finance |
| Custom configurations, bugs or technical root causes | Engineering |
| Strategic decisions, exceptions or high-stakes situations | Leadership |

As an illustration, a customer who asks whether a documented feature exists has posed a factual question that can be answered directly. A customer who asks when an unreleased feature will ship has raised a roadmap timeline, and the skill sends that question to the product team.